**Q: I'm fairly new on our advisory team and quarterly reviews eat up my week. Could Claude with the Addepar connector help me get ready, or does it do other day-to-day things too?**

Quarterly review preparation is one of the uses Addepar names for its Addepar MCP connector, which links Claude to a firm's Addepar portfolio data. With it, investment professionals can use Claude to gather the data needed to prepare for a quarterly review. The Claude marketplace listing names two other everyday tasks alongside that one: reviewing transactions and identifying trends across clients. For transaction work, the connector's tools include `get_transactions`, `get_transaction_attribute_metadata` and `search_transaction_query_attributes`. You would ask your questions in plain language and get answers grounded in your firm's Addepar data.